The floor in `ClaudeRunnersBelowFloor` is the `2` at the end of its `expr`, the runner count under which this Prometheus alert fires. The alert serves fixed fleets of runners, which execute cloud sessions in a Claude Code self-hosted environment (public beta on Team and Enterprise plans). Set the floor to about half your replica count, rounded up. With three replicas, keep `2`, and the alert fires when one runner or none is left.

```yaml
expr: (count(claude_code_self_hosted_runner_info{namespace="claude-runners"}) or vector(0)) < 2
```